**Q: I figured skills inside a plugin have their own namespace. Can one really clash with a skill our organization already has?**

Yes, for plugins in the library marketplace. When a new version of such a plugin adds a skill whose name matches an organization skill, the Claude Enterprise Plugins API rejects the upload with `409` and the error code `skill_name_taken`.

Suppose your organization has a skill called `account-research`, and your next version adds a plugin skill with that name. You have two ways forward: rename the skill in the files you upload, or remove the organization skill in claude.ai and upload again. This differs from a `409` with no `error_code`, which means another upload or served-version change is in progress and calls for a short wait and a retry.